Higher per-token pricing is one thing to plan for when swapping a Haiku model for Claude Sonnet 5.6, and request compatibility is another. Messages API code that forces a tool call will receive errors from Claude Sonnet 5.6, as will code that modifies earlier conversation turns. Any setting meant to shut thinking off also has to go, because Claude Sonnet 5.6 does not allow disabling it. This list of major changes belongs to the migration whose starting point is Claude Haiku 5.5.